**Whether a webhook endpoint receives deliveries (Claude API, beta)**

Whether deliveries are sent to an organization webhook endpoint is expressed in the Claude API by a state with two possible values:

```
"disabled"
"enabled"
```

An endpoint's state is one or the other of these strings. In the beta organization Webhooks API, which creates, lists, retrieves, updates and deletes an organization's webhook endpoints and regenerates their signing secrets, the type holding these two values is called `BetaOrganizationWebhookEndpointState`.